**`subscribeWithView` in the Zoom Video SDK Canvas API**

`subscribeWithView` is the canvas method that the Zoom plugin's Windows example calls to render a user's video into a window. The Canvas API lets the SDK draw video directly to the app's window. The canvas, an `IZoomVideoSDKCanvas*`, comes from `user->GetVideoCanvas()`. The example passes the window handle, `ZoomVideoSDKVideoAspect_PanAndScan` and `ZoomVideoSDKResolution_Auto`, and checks the returned `ZoomVideoSDKErrors` value against `ZoomVideoSDKErrors_Success`.

```cpp
IZoomVideoSDKCanvas* canvas = user->GetVideoCanvas();
if (canvas) {
    ZoomVideoSDKErrors err = canvas->subscribeWithView(
        hwnd,
        ZoomVideoSDKVideoAspect_PanAndScan,
        ZoomVideoSDKResolution_Auto
    );
```